A language-practice app streams Claude's replies from a Go backend, and it also needs each finished reply for the learner's history. The developer has been stitching text fragments together in a string buffer.

The Anthropic Go SDK can assemble the full message during streaming. Declare an empty `anthropic.Message`, then feed every event into its `Accumulate` method. That method returns an error, which should be checked on each pass.

```go
stream := client.Messages.NewStreaming(context.TODO(), anthropic.MessageNewParams{
	Model:     anthropic.ModelClaudeOpus5_6,
	MaxTokens: 1024,
	Messages: []anthropic.MessageParam{
		anthropic.NewUserMessage(anthropic.NewTextBlock("Greet me in Spanish.")),
	},
})

message := anthropic.Message{}
for stream.Next() {
	event := stream.Current()
	err := message.Accumulate(event)
	if err != nil {
		panic(err)
	}
}
if stream.Err() != nil {
	panic(stream.Err())
}
```

When the loop finishes without errors, `message` holds the complete reply as an `anthropic.Message`, and the homemade buffer is no longer needed.